Before installing anything new, a retired bookkeeper who took up longboarding likes to know who stands behind it. His grandson suggested a surf forecast add-on for Claude, and he asked whether anyone had checked who the maker was.

The Claude marketplace listing for the Supersurf plugin answers this in a field called "Developer tier". For Supersurf, the tier is Verified. The listing explains the label this way: "Verified plugins come from developers whose identity Anthropic has verified."

So the check was made by Anthropic, and the thing it checked was the identity of the developer. In the case of Supersurf, that developer appears under "Made by" as "system operator". To confirm this himself, the bookkeeper can open claude.com/marketplace/plugins/supersurf and read the Developer tier field, which also has a "Learn more" pointer beside the explanation.